A web app that embeds a full-page Zoom meeting may need to load a language, load it again, check which language is current, or retrieve every translation. In Zoom Meeting SDK Web Client View, each of those jobs has its own method, and all four belong to `ZoomMtg.i18n`, as the Zoom plugin's `zoom-meeting-sdk-web-client-view` skill shows:

```javascript
// Load language
ZoomMtg.i18n.load('de-DE');

// Reload language
ZoomMtg.i18n.reload('de-DE');

// Get current language
ZoomMtg.i18n.getCurrentLang();

// Get all translations
ZoomMtg.i18n.getAll();
```